**`sandboxes/go.mod`: a separate Go module**

`sandboxes/go.mod` makes the `sandboxes/` directory of anthropics/anthropic-cli a Go module of its own. That directory holds the self-hosted sandbox code for Claude Managed Agents, and nothing in it changes the `ant` CLI. Its dependencies stay out of the CLI's module, and the dispatcher, the program that gives each session its sandbox, is a separate binary. The Apache License 2.0 covers everything under `sandboxes/`.